A hobbyist named Tomasz catalogs his board game collection with a small Python script that calls the Claude API. He needs Claude's answers as JSON so that he can load them into his list, but he would prefer not to declare any tools in his requests. The example he found does everything through a tool definition, and he wonders whether another route exists.

One does. The Claude Cookbook recipe "Extracting structured JSON using Claude and tool use" (April 3, 2024) gets JSON by defining a custom tool with a schema for the output. For people who want structured JSON data without using tools, it names a different recipe: the "How to enable JSON mode" cookbook. Tomasz should turn to that one for the tool-free approach, and return to the tool use recipe if he later decides to describe his fields in a tool's `input_schema`.